A freelance developer, Hana, notices that her syntax checks keep returning zero even though the code inside Claude's answers looks right. The responses open with a friendly sentence and end with a paragraph of explanation, so the parser fails on the prose.

This is a Format failure in code-based grading, where Format means returning only the requested code type with no explanations. The Claude Academy course "Claude with Google Cloud's Vertex AI" recommends making the prompt more specific about the expected output, with instructions like these:

```
* Respond only with Python, JSON, or a plain Regex
* Do not add any comments or commentary or explanation
```

The first line names the allowed output types, and the second excludes everything that is not code. Hana adds both to the prompt she is evaluating, reruns the evaluation and compares the new score with her baseline.